**Checking a pilot against the published Sonnet 5 costs**

A pilot of a menu-description writer for restaurants consumed 3 million input tokens and 500,000 output tokens on Claude Sonnet 5. The developer wants a dollar total on the same footing as Anthropic's cost-and-intelligence guide.

The guide prices Claude Sonnet 5 at $2 USD per million input tokens and $10 USD per million output tokens. Applied to the pilot:

```text
input:  3.0 million x $2  = $6
output: 0.5 million x $10 = $5
total:                      $11
```

An output token costs five times an input token at these rates, which explains why the much smaller output count makes up nearly half of the total. Keep the two counts in separate columns. These two rates cover input and output only; cache reads have their own price, which differs by model.